After changing Claude's settings for a Slack channel, a developer may notice that a workspace-level value is missing from the result. That is expected: inherited values are not part of it, and only what the channel stores for itself appears. This is how the response to a channel update works in the Claude Tag API, available in beta to Claude Enterprise organizations only.